**`chatClient.send` and `chatClient.sendToAll`**

`send` and `sendToAll` are the two chat methods shown for webinars in the Zoom plugin's Meeting SDK webinars reference (partner-built, in anthropics/knowledge-work-plugins). Both belong to the chat client returned by `client.getChatClient()`. In the reference, an attendee uses `chatClient.send(...)` to message all panelists. The `chatClient.sendToAll('Hello everyone!')` call messages everyone, and it carries a condition: sending to everyone applies only if that is allowed.

```javascript
const chatClient = client.getChatClient();

// Send to panelists (attendee)
await chatClient.send('Question about pricing', /* to all panelists */);

// Send to everyone (if allowed)
await chatClient.sendToAll('Hello everyone!');
```